Acceptance of an invite to join an organization as a user leaves a record in the Claude Compliance API activity feed. To list those acceptances and nothing else, filter the feed with the `activity_types[]` query parameter. The type that marks an accepted organization user invite is `org_user_invite_accepted`, so the request looks like this:

```
GET /v1/compliance/activities?activity_types[]=org_user_invite_accepted
```